**C# agent drops one call per token rotation, then carries on**

*Sandboxed agent on the Anthropic C# SDK, reading a Linked billing customer's token from a credentials file. After each refresh exactly one request dies with `401`. Is my file write broken?*

Probably not, because this is how the C# SDK behaves on its own, and the TypeScript SDK does the same. Within a few minutes of a refresh, the earlier access token is rejected with a `401`. Other clients can reread the credentials file and resend, but with these two SDKs that request simply fails.

The fix is to send the failed Claude API request once more: the next request uses the new token. Linked billing is part of Claude Platform OAuth, currently in beta.